**Q: I'd bet retries without backoff top the list of usual suspects in the `incident-triage-runbook` skill. Am I right?**

They are on the list, but in last place. The skill, from the "Ship Your First Managed Agent" workshop in anthropics/cwc-workshops, records five code changes that have burned the SRE team of the workshop's fictional e-commerce stack, in rough order of how often:

1. A per-row query where there used to be a batch
2. A cache decorator removed "temporarily"
3. A new query with no index
4. A blocking call in an async handler
5. A retry loop with no backoff

The ranking is described as rough. The agent uses the list when a deploy lines up with a metric change, checking the deploy's diff for these patterns.